A developer looking for a way to delete an organization service account in the Anthropic Rust SDK will find no `delete` method on the service accounts resource. The available operation is archiving, sent as a POST to `/v1/organizations/service_accounts/{service_account_id}/archive`, with a `BetaServiceAccount` as the awaited result. The beta method that does this is `client.beta().organization().service_accounts().archive(ServiceAccountArchiveParams)`.

```text
archive(ServiceAccountArchiveParams)
  POST /v1/organizations/service_accounts/{service_account_id}/archive
  -> BetaServiceAccount
```